Having written a few search functions for his Python agent, Kwame now wants it to carry notes between sessions, and he'd like working code to read before writing his own.

The file to open is `memory.py` in the guided demo of Anthropic's Agent SDK workshop, which is built on the Claude Agent SDK. It has two halves. The tool half, which lets the agent choose what to save, will look familiar to him: it uses the `@tool` decorator and an MCP server, the same pattern as the demo's research tools.

The hook half has a different shape. A hook is a callback that the SDK fires automatically on a lifecycle event, and it is written as an async function with a specific signature, wrapped in `HookMatcher`. This one is attached to `UserPromptSubmit` and returns saved notes in this form:

```python
return {
    "hookSpecificOutput": {
        "hookEventName": "UserPromptSubmit",
        "additionalContext": "MEMORIES FROM PREVIOUS SESSIONS:\n- [preferences] User prefers bullet points...",
    }
}
```